After picking the company's private link from a dropdown in the Claude Console, a wedding caterer's developer faces two empty fields. She wants the agent to reach the menu-costing server and is unsure what to type or how to confirm it.

She is attaching an MCP tunnel (a Claude Platform research preview that connects a workspace to private Model Context Protocol servers) to an agent in Claude Managed Agents. Once the tunnel is selected, the Console asks for two values:

- **Subdomain**: the name that her proxy, Anthropic's routing component running in her network, routes to one specific MCP server, for example `menus`.
- **Path**: whatever the upstream MCP server expects. FastMCP's `streamable-http` transport serves at `/mcp`, while other servers might use `/` or a custom path.

The **Resolves to** line then displays the exact URL, which she can compare with the address she intended.